**Can a session message show up under my own span?**

*I'm working with beta sessions in the Anthropic PHP SDK and holding a `$session`. What does sending it some user text look like, and will that call nest in my OpenTelemetry trace?*

Send a `user.message` event through `$client->beta->sessions->events->send`. The session ID comes first, and the text goes in a `text` content block. Make the call while your span is active:

```php
$scope = $span->activate();

try {
    $client->beta->sessions->events->send(
        $session->id,
        events: [
            [
                'type' => 'user.message',
                'content' => [['type' => 'text', 'text' => 'Summarize the open issues']],
            ],
        ],
    );
} finally {
    $scope->detach();
    $span->end();
}
```

`$span` is an application span you have already started. Because the send happens inside it, the SDK span nests under your span and the Claude API span nests under the SDK span.